**Q: If my Claude agent in Microsoft Foundry calls an outside tool, what decides which data leaves Azure?**

For calls made through the MCP connector, the webinar "Claude in Microsoft Foundry: Tool Integrations in Practice" points to the connector's scoping. The MCP connector is the integration that the webinar's example agent uses to call an external tool. According to the on-demand session, which concerns Claude in Microsoft Foundry hosted on Azure, the connector's scoping controls what data leaves your Azure environment, and how that works is one of its listed topics. The webinar also covers the setup checks that get all five of its tools running correctly the first time: tool search, the MCP connector, web search, web fetch, and structured outputs.